Looking things up on Upwork from Claude relies on tools named for what they retrieve. Accounts have `upwork__get_account` and `upwork__list_accounts`, while an agency and a profile have `upwork__get_agency` and `upwork__get_profile`. Job postings, messages and drafts match `upwork__get_job_posting`, `upwork__get_messages` and `upwork__get_draft`. Rate insights, upload status, client invitations and tool help match `upwork__get_rate_insights`, `upwork__get_upload_status`, `upwork__list_client_invitations` and `upwork__get_tool_help`. Each of these lookup tools belongs to the Upwork plugin for Claude.